**Last round's summary text vanished from `narrative.md` after the new round was scored. Bug?**

That is intended. In a Claude eval hill-climb, `narrative.md` is overwritten wholesale after each scored round. It works as a snapshot of the story so far, not as an append-only log, so the earlier paragraph gives way to a fresh one about which variant is winning now and why. The layout stays fixed: the current status table, with one row per round, sits above the summary paragraph. Earlier rounds remain on record in that table and in their own directories, where `vN/change.md` holds each rationale and `vN/summary.json` holds each result. The new paragraph is written from all of those files.